For companies that provide Enterprise Frontier Safeguards (EFS) to customers, selecting the internal Anthropic organization too early can block a link, and so can opening the Verification Portal from it. The risk lasts until the internal organization is linked to the customer-serving one. The control to leave alone in the meantime sits at the foot of the portal's sidebar: the current organization's name, which changes organizations when clicked.